SEP-2567, created on 2026-03-11, has three parts of different weight for the Model Context Protocol (MCP). Its normative content is the removal of sessions. Session-independent list endpoints follow as a consequence of that removal. Explicit state handles, which are identifiers returned by a creation tool and passed to later calls, are guidance that fills the resulting gap. The specification documents and recommends them as a tool-design pattern, much as it might document pagination or error-message conventions, but it does not implement them.